Creating a Claude Tag Bundle, or calling its repositories or plugins, is where a plain resend after a server-side failure is the wrong first move. With repositories or plugins, read the list again to see what was stored before retrying. Other requests to the Claude Tag API (beta, limited to Claude Enterprise organizations) can go out again exactly as they were, with exponential backoff and a bounded number of tries. This handling applies to `503`, which usually passes, and equally to `500`, the internal error status.